**Claude SDK browser toolset: container requirements per session**

The browser toolset in the Claude Python and TypeScript SDKs (beta) sends Claude's browser calls to a driver that you supply. Each session's browser belongs in its own container or VM with minimal privileges, configured as follows:

- The browser process runs under a non-root user.
- The root filesystem is read-only, if the browser permits that.
- The only host mounts are the upload and download directories you configured, if you configured any.
- The environment holds no credentials.
- The browser profile is fresh.
- No filesystem is shared with any other tool that Claude can call.